Two colleagues at a climbing-gym chain each edited the settings for a class-booking agent. One entered the name of the company's Foundry resource, and the other entered the address of an internal proxy. The merged file now holds both.

A self-hosted Claude Managed Agents server on the `foundry` provider should have one of these settings, not both.

Keep `inference.foundry.resource` (`CMA_INFERENCE__FOUNDRY__RESOURCE`) to call the resource at its default address. The server builds that address from the name:

```
https://<resource>.services.ai.azure.com/anthropic
```

Keep `inference.foundry.base_url` (`CMA_INFERENCE__FOUNDRY__BASE_URL`) to reach the resource at some other address, such as the proxy. That URL ends in `/anthropic`.

If the gym's calls are meant to pass through the proxy, the resource line is the one to delete. Both settings apply only to `foundry`, and neither has a default.